**Honestly, I'm bad with spreadsheets. I wouldn't notice if AI botched an analysis. Is it still useful to me?**

Yes. Claude Academy's Claude 101 course suggests working with AI the way you would with a data analyst on your team: bring your question or idea and ask specifically for help understanding what a solution could look like. AI can brainstorm and implement solutions you might not have thought of, and its strength at coding helps with tasks such as writing Excel formulas and reformatting messy data. Keep asking for clarifications and explanations as you go, so that you can follow the process and understand the final output. You remain accountable for checking that the results make sense.